Scientific-problem-selection, a skill in Anthropic's Bio-Research plugin, evaluates research ideas on two axes. The X-axis is likelihood of success, and the Y-axis is impact if successful. The component skills within its framework help move an idea rightward, which means more feasible, and upward, which means more impactful.